`claude plugin uninstall`, run a second time, removes a Claude Code plugin that stays listed on Windows because its project folder was recorded under two path spellings. Use the same `--scope` and the same folder as the first run. The repeat finds no record under its own spelling, so it deletes the other one. For a project-scope install:

```shell
claude plugin uninstall <name>@<marketplace> --scope project
claude plugin list --json
```

The second command confirms the row is gone. Before v2.1.295, the repeat failed with `Plugin "<name>" is not installed in project scope`, so run `claude update` first on those versions.